Nadia, a team coordinator, is sketching columns for an invitation tracker: recipient, role, when it went out, when it lapses and who created it. She wonders whether the Claude API supplies all of that.

The example response for List Invites (`GET /v1/organizations/invites`, in the beta organization API) shows one invite in its `data` array:

```json
{
  "id": "invite_015gWxCN9Hfg2QhZwTK7Mdeu",
  "accepted_at": "2019-12-27T18:11:19.117Z",
  "created_by": {
    "type": "user_actor",
    "user_id": "user_01WxYzAbCdEfGhJkMnPqRsTu"
  },
  "email": "user@example.com",
  "expires_at": "2024-11-20T23:58:27.427722Z",
  "invited_at": "2024-10-30T23:58:27.427722Z",
  "rbac_group_ids": ["string"],
  "role": "admin",
  "status": "pending",
  "type": "invite"
}
```

Her columns map to `email`, `role`, `invited_at`, `expires_at` and `created_by`, which appears here as an object with `type: "user_actor"` and a `user_id`. The example also carries `status`, `accepted_at`, an array of strings named `rbac_group_ids`, a `type` of `"invite"` and an `id` that begins with `invite_`.